**I'm new to Claude plugins and keep seeing "API Connections - Automations.app" in the marketplace. Is it one big tool, or several smaller pieces? And what ground does it cover?**

It is a set of smaller pieces. According to its Claude marketplace listing, API Connections - Automations.app contains 12 independent API connection skills. The listing says they cover secure authentication, validation, field discovery, read-only queries, pagination, sync, caching, quotas, normalization, permissions and credential lifecycle. Individual skills have descriptive names, such as `api-auth-method-mapping` for authentication design, `api-cache-and-freshness` for caching and `api-credential-lifecycle` for planning how credentials are handled over time.